To limit the length of just one reply from Claude Opus 5.6 in Python, add a system message after the user turn that stops rendering when a later user message arrives. This is a turn-scoped system message. Because it is in beta, the request goes through the Python SDK's `client.beta.messages.create` with the header listed in `betas`.

```python
client = anthropic.Anthropic()

messages = [
    {"role": "user", "content": "Summarize the database migration status."},
    {
        "role": "system",
        "clear_at": "next_user_message",
        "content": "The reader is on call: keep this reply under 50 words.",
    },
]

response = client.beta.messages.create(
    model="claude-opus-5-6",
    max_tokens=4096,
    messages=messages,
    betas=["mid-conversation-system-clear-at-2026-08-21"],
)
```